**How Claude Reaches Data in Databricks**

The Databricks integration connects Claude to an organization's internal data through Unity Catalog in its Databricks workspace. Once connected, Claude can analyze databases, run the organization's custom business logic, and access unstructured documents. Three workspace components make this possible, and each one has its own Databricks server that is added to Claude as a separate connector.

*Unity Catalog functions* are custom Python or SQL functions that an organization has written for calculations, data transformations, or calls to external APIs. Claude runs them through the **Functions Server**. A company that has built a customer health score function, for example, can have Claude apply that same score in every analysis.

*AI Search*, formerly called Vector Search, consists of semantic indexes built on the organization's documents and datasets. The **AI Search Server** lets Claude find content by meaning, so a passage can match even when it uses none of the exact keywords in the question. Contracts, research reports, customer feedback and technical documentation benefit most, because they often express one idea in several ways.

*Genie* is a natural language interface that turns plain English questions into SQL. It reads metadata about tables and columns to understand business terminology. The **Genie Agent Server** provides this translation for one Genie Agent, which was formerly called a Genie Space. A person can ask Claude "What was our revenue growth last quarter?" and Claude uses Genie to generate and execute the query, so nobody has to write the SQL by hand.